Orchestrator-subagent is a multi-agent pattern defined by hierarchy. A lead agent, the orchestrator, plans the work, may handle some subtasks directly while dispatching others to subagents, and synthesizes the returned results into a final output. Anthropic recommends it when task decomposition is clear and subtasks have minimal interdependence. Its example is an automated code review system in which checks for security vulnerabilities, test coverage, code style and architectural consistency each go to a specialized subagent.